**Q: Why did the early adopters of self-hosted Claude Code choose it?**

Anthropic reported a few key reasons among organizations in its preview program for Claude Code self-hosted environments, the feature that runs sessions on an organization's own infrastructure and was announced in public beta on August 6, 2026. It named three. The first was network access, since sessions can reach internal services, databases and registries without exposing them to the public internet. The second was customizability, through pre-installed compilers, SDKs and internal CLIs. The third was compliance, which Anthropic described as source code and build artifacts staying on infrastructure the organization controls.